To keep histories tidy, the author of a recipe site's nutrition calculator planned an extra API call each time an editor abandons a bulk recalculation, purely to tell Claude that the job was dropped.

That request is unnecessary. On the Claude API, an async tool call (one whose latest result says `running`) is ended early by a `failed` result in `messages`, and the timing depends on what the conversation does next.

If the editor has left and the app has stopped work on the conversation, the app writes the `failed` result into its stored `messages` and sends nothing. The result takes effect whenever the conversation is next sent.

If the editor drops only that recalculation and keeps chatting, the `failed` result travels in the next request. In both cases the app stops the recalculation in its own code, since the result only informs Claude.